An admin who restricted Claude Tag's Amplitude key pair to `GET` requests shouldn't expect that limit to carry over to a signed-in credential, since it affects only the API key and secret key. On the other route, each request from Claude is governed by the roles and project access of the Amplitude user who signed in, and Amplitude determines what that user may read or change. That route is **Sign in to Amplitude as Claude**.